**A pinned container image and a red pipeline**

Two verifiers run at a veterinary-appointment booking service: `axt-verify` in a container image pinned months ago, and a small custom checker. The team wants to know how each should be prepared for the day the signer changes.

They follow different timing. Both check checkpoints, the signed statements covering the Access Transparency transparency log, which is in beta and read by eligible customers through the Compliance API. The switch date is the day a new key replaces the ECDSA key. Upgrade `axt-verify` on that date: a release that lacks the key in use fails with exit status `1`, and running the matching release clears the failure. The pinned image would turn the pipeline red until it is rebuilt. The custom checker is updated earlier, by adding the new key's fingerprint and its switch date before the date arrives.